A higher per-token price than expected on Amazon Bedrock can come from leaving Claude Code's primary model unpinned. With no pin in place, the primary model is an Opus model, and Sonnet models have a lower price per token than Opus models do. Anyone who deploys Claude Code on Amazon Bedrock without pinning a primary model is therefore charged at the Opus rate.